**Sorting an activity feed by who is speaking**

Hana is designing a live activity panel for a logistics company's internal assistant, written in TypeScript on the Claude Agent SDK. Messages from the main agent and from its delegated helpers arrive in one stream, and she wants to indent the helpers' messages and label each with its owner.

Two fields do this. The helpers are subagents, separate agent instances spawned by the main agent. When `parent_tool_use_id` is set on a streamed message, that message comes from within a subagent's context. On assistant and user messages, `agent_id` identifies the subagent: it matches the `task_id` on that subagent's `task_started` and other task events.

```typescript
const msg = message as any;
if (msg.parent_tool_use_id) {
  console.log("  (running inside subagent)");
  if (msg.agent_id) {
    console.log(`  agent_id: ${msg.agent_id}`);
  }
}
```

`agent_id` requires TypeScript Agent SDK v0.3.292 or later, and it stays the same when the subagent is resumed.